Inserting `Sleep(200)` between calls is the remedy that the Zoom plugin (`partner-built/zoom-plugin` in `anthropics/knowledge-work-plugins`) gives for video canvas subscription calls issued too often in a Windows Video SDK app. The failure it addresses carries code 6 in the table of subscribe fail reasons and is named TooFrequentCall. In C++ the value is `ZoomVideoSDKSubscribeFailReason_TooFrequentCall`, passed as the `reason` argument of `onVideoCanvasSubscribeFail`.